Foremen paste lengthy daily logs into a construction-site assistant. The developer intends to let the chat fill almost to capacity and only then ask Claude for a summary on the side, reasoning that the summary request is housekeeping and doesn't add to traffic.

Both assumptions fail for background compaction, the beta Claude API pattern (`compact-2026-09-04`, select models) that writes a summary while the chat carries on.

On room: the history doesn't shrink until the summary is swapped in, and every log pasted meanwhile lands on the full history. The request should start while the context window still has space for those turns.

On traffic: the compaction request counts against rate limits just as any other request does. For as long as it runs, the application has two requests open at once, the summary and the foreman's current turn.